**Slightly nervous question: if I run /first-week-plan in Claude, is it going to start sending invites to the new hire and their manager?**

The example skill in Claude Academy's HR tutorial is explicitly told not to. A skill is a saved set of instructions for one task, and the last step of `/first-week-plan` reads: "Create the plan as a doc. Do not send invitations or messages." What you get is a doc, and other people can't open it until you share it. That restriction comes from the message used to create the skill, which ended with "It should not send invitations or messages." Include a similar line when you create your own version.